**Claude cited pages 1 to 2 of my PDF, but the quote is entirely on the first page. Is the end page wrong?**

The end page is not inclusive, so the citation is consistent with what you see. In Claude API `page_location` citations, the format returned for PDF documents, page numbering begins at 1 and `end_page_number` points one past the last cited page.

The Claude Cookbook's Citations notebook shows this with Amazon's 2023 shareholder letter. Text found on page 1 alone comes back with these values:

```json
"start_page_number": 1,
"end_page_number": 2
```

If you show the range to users or look up the pages in code, treat the last cited page as `end_page_number` minus 1.